The `sandbox` option of the Claude Agent SDK for TypeScript changed in version 0.3.345 in how it combines with inline `settings`. An `allowRead` entry given in inline `settings` no longer applies when it lies inside the `denyRead` of the `sandbox` option. For such an exception to take effect, it has to be listed in the `sandbox` option's own `allowRead`.